**Which failure does exit code 1 stand for in `Error: Claude Code process exited with code 1`?**

The number alone doesn't identify the failure. `Claude Code process exited with code N` means that the underlying `claude` process exited with a non-zero code. The message comes from the wrapper, meaning the program that launched Claude Code for you, such as an IDE extension or an Agent SDK application.

The real error is in the output of the `claude` process itself. When the wrapper captured any of that output, it appends it to the message. Otherwise, the wrapper keeps it in its logs. In the VS Code extension, the **Show logs** link shown with the error leads to the underlying failure.